How many dynamic workflow runs can be open together in Claude Managed Agents (beta)? The default ceiling is 10. These runs are started by the session's agent for work that splits into many pieces, and a further start attempted at the ceiling is turned down by the server. The client finds out through an event on the primary thread's stream that has no run behind it, so its `workflow_run_id` is `null`. That event is `workflow_run.error`, and its `error.type` reads `max_workflow_runs_error`.